**Q: I shrank my MCP app's payload by keeping only the columns named in `field:` keys of my rendering spec. It fits now, but the widget shows NaN. What did I miss?**

You probably dropped a column that appears only inside an expression. The payload-budgeting reference of the `build-mcp-app` skill (mcp-server-dev plugin) says to walk the spec for two kinds of reference when pruning: `field: "..."` keys, and `datum.X` / `datum['X']` inside expression strings. The trap is a `calculate` transform that aliases a column. The alias appears as `field:`, but the source column appears only as `datum.X`. A pruner that reads `field:` keys alone removes that source column, and the widget is left with NaN.